**Where an EFS bucket, its key and its grants come from on Google Cloud**

Storing Sealed Safety Data in your own Google Cloud project, under the Enterprise Frontier Safeguards beta on Claude Platform, calls for several resources: a bucket, a Cloud KMS key at the `HSM` level to encrypt it, custom roles, and grants that give Anthropic's accounts access. The bucket is also readied for Transcripts and Safety Cases. A single Terraform apply does all of this. The file to apply comes from the Claude Console and is named `customer-bucket-setup-gcs.tf`.